**Reference: what expires, and when, in an EFS customer-held bucket**

Enterprise Frontier Safeguards (EFS) on Claude Platform can store data in an Amazon S3 bucket that the customer owns. The bucket is versioned, so an expired or replaced file becomes a noncurrent version, which has its own timer. The Terraform setup file defines these lifecycle rules:

| Prefix | Current version expires after | Noncurrent version expires after |
|---|---|---|
| `slab/`, `media/` | no rule | 3 days |
| `safeguards-data/slab/`, `safeguards-data/media/` | no rule | 3 days |
| `inventory/`, `safeguards-data/inventory/` | 14 days | 3 days |
| `transcripts/` | `transcripts_expiry_days` | 3 days |
| `review-summaries/` | `transcripts_expiry_days` | 3 days |
| `review-` (any key starting with it) | `review_expiry_days` | `review_expiry_days` |

Retained data lives under the slab and media prefixes, where lifecycle rules leave the current version alone. Review summaries match two rows, and the shorter period applies to them.

Two more rules have empty filters and cover the whole bucket. One aborts incomplete multipart uploads 7 days after they start, and the other removes expired delete markers.

The inventory prefixes receive output from four S3 Inventory configurations, each daily, in Parquet, and listing all object versions. `anthropic-slab` reports on `slab/` and `anthropic-media` on `media/`, both delivering to `inventory`. Their counterparts `anthropic-safeguards-slab` and `anthropic-safeguards-media` cover the equivalent `safeguards-data/` prefixes and deliver to `safeguards-data/inventory`. Reports stay in the bucket they describe.

Leave the rule set exactly as generated. Dropping a required rule or adding your own expiry rule makes the bucket fail the Claude Console's "Test setup" or a subsequent check.